**Hand-off memo: what to fix before rerunning the model comparison**

Our support assistant still carries the prompt and request settings written for an older Claude model. Last week's comparison of candidate models ran on top of them, so none of those scores or cost figures should be kept. The reasons follow.

*The comparison came too early.* In an eval-driven cost-reduction search, the audit of prompt and request config precedes the model × effort search. Stale prompt content and leftover parameters distort every result gathered after them. The audit is a cheap, one-time job that makes the remaining measurements cleaner.

*The ranking may be wrong.* Newer Claude models obey legacy prompt scaffolding more literally. Judged under our dated prompt, a candidate can land in the wrong position relative to the others, and the swap can end up adding cost.

*The thinking configuration needs a look even though nothing failed.* A measured migration showed two outcomes for legacy thinking settings. A planted configuration in a dated budget-tokens shape was refused at the field level by every current Claude model, as probes verified, and no comparison could run until it was re-authored. The period-correct form, the one that does run everywhere, does not crash and inflates cost. That second outcome is the worse one, since no error draws attention to it. Our requests succeeding therefore says nothing about whether the setting is costing us money.

*Next steps.* Discard last week's numbers, complete the audit, re-author any legacy thinking settings it turns up, and only then start collecting model and effort measurements on the eval.